**Plotting daily spend without double-counting midnight**

Yuki is charting each teammate's Claude cost day by day for a media company. Her first response has no times on its rows, and she is unsure which day owns the stroke of midnight.

In the legacy Claude Enterprise endpoint `GET /v1/organizations/analytics/user_cost_report` (scope `read:analytics`), a row's `ending_at` is null unless `bucket_width`, the time-bucket size, is set to `1d`, `1h` or `1m`. Once set, `ending_at` is the end of the row's UTC bucket as an RFC 3339 timestamp, equal to the row's `starting_at` plus one `bucket_width`. The end is exclusive, so midnight belongs to the next day's bucket. Setting `bucket_width` also makes the `ending_at` query parameter required.

```bash
curl -G https://api.anthropic.com/v1/organizations/analytics/user_cost_report \
    -H 'anthropic-version: 2026-10-21' \
    -H "Authorization: Bearer $ANTHROPIC_API_KEY" \
    -d 'starting_at=2026-09-01T00:00:00Z' \
    -d 'ending_at=2026-09-08T00:00:00Z' \
    -d 'bucket_width=1d'
```

New integrations should use `GET /v1/organizations/analytics/cost`.